Under a minute, and usually within half a minute, is how long WeInc says a user waits to see a rebuilt website design. The result shows up in the chat as a preview link. These timings are WeInc's own claim about Copy Any Design, its plugin listed in the Claude marketplace.